The `spend_summary` of a `pending` spend limit increase request holds two live figures about the Claude Enterprise member who asked for more usage: the effective spend limit that currently applies to them, and their spend so far in the period. Those figures are normally enough for an admin to approve or deny without a further Spend Limits API call. The field might be `null` if it could not be computed, so review code should check for that. On `approved` and `denied` requests it is `null` as well.